Single-cell RNA-seq data from an organism that is neither mouse nor human needs its own gene name prefixes for quality control. The correct prefixes can be looked up in Ensembl or in the reference annotation, and the patterns in the script are then edited to follow that organism's nomenclature. This instruction comes from the "Other Species" entry of the scverse quality control guidelines in the single-cell-rna-qc skill, which belongs to the bio-research plugin in Anthropic's knowledge-work-plugins repository.